Marisa has just taken over a payments service whose repository has no shared request collections, no automated API checks and no published reference. She already works through a coding agent all day and would like to handle the API chores there too, without switching tools for each one.

The Postman plugin, listed in the Claude plugin marketplace on claude.com, is made for working with Postman from an agent. It covers six jobs: bootstrapping a repository's Postman setup, mocking an API before it is implemented, running collection and governance checks in CI, monitoring a live endpoint, deploying and debugging Postman Flows, and publishing generated API documentation. Marisa's first need, the missing setup in her repository, is the first job on that list. She can install the plugin with the "Add to Claude" link on its listing.